**Two flags compared: `requirement_not_locatable` and `is_subjective`**

The `ncr-writeup` skill in Anthropic's Claude for Manufacturing plugin uses two flags for nonconformance reports (NCRs) that lack a clean, measurable citation. They describe different situations.

| | Requirement cannot be found | Subjective finding |
|---|---|---|
| Typical case | A search of the documents yields no requirement for the characteristic | "The surface looks wrong." "It sounded rough." "The colour is off." |
| Flag | `requirement_not_locatable: true` | `is_subjective: true` |
| Other handling | Leave `requirement_cited` null and flag the NCR as blocking | Capture the finding as observed and say explicitly that no measurable requirement was cited |
| What is forbidden | Inventing a requirement | Inventing a number to make the finding look measured |

The reasons behind the flags differ too. For a missing requirement, the skill refers to the plugin's shared file `absent-is-not-zero.md`: an untraceable tolerance that looks plausible does more harm than an admitted gap, because people will believe it and go on to defend it to a customer.

A subjective finding is handled with respect. The skill regards such observations as real and often correct, since the eye of an experienced inspector is genuine evidence. The flag matters to the skill that consumes the NCR: `root-cause-capa` cannot run a computed pattern check against a characteristic that was never measured, and it needs to know this before it attempts anything rather than discovering it.

For the subjective case the skill adds one further instruction. Claude should ask whether the characteristic could be measured, because it often can be and nobody has done so.